`--artifact` is an optional flag of `pack.mjs`, the packing script in the html-plan plugin (GitHub repository anthropics/claude-plugins-community). The script normally writes `plan.packed.html`; with this flag it also writes `plan.artifact.html`. That second file is the same page without its own `<html>` and `<body>` elements, intended for a host that adds them.

```
node runtime/pack.mjs plan.html --artifact
```